Binary or large files, such as a spreadsheet, can be added to a Terraform-managed Claude skill by uploading them from disk, and Terraform state then keeps nothing of the file except its SHA-256. With the Anthropic Terraform provider, the upload is declared through the `source` attribute of a `file` block in `anthropic_beta_skill`. The hashes of files uploaded this way are readable in lowercase hex, indexed by each file's `path`, from the read-only map `source_sha256`.

```terraform
file {
  path   = "my-skill/template.xlsx"
  source = "${path.module}/files/template.xlsx"
}
```